**A document Q&A agent gets too many answers wrong**

The fixes for such an agent on Claude Managed Agents (beta) all apply to the agent itself, with no grader added. First, confirm that it has the right documents and tools. Second, add a `system` prompt instruction to review its work before it responds. Third, let it work harder per answer than the model does by default. With Claude Fable 5.2 or Claude Mythos 5.2, levels beyond `high` call for a measured improvement first. That third control is `effort`, set as `model: {"id": ..., "effort": ...}`.